Claude Opus 5.6 powered the prototype of a boat-charter company's agent, which checks marina websites for free berths. The prototype ran on the Claude API, and the production version is meant for Amazon Bedrock.

The model needs a second look before the move. On Amazon Bedrock's Messages API, the browser use tool (`browser_toolset_20260801`), which lets Claude act on webpages in the application's own browser, supports 10 models:

- Claude Fable 5.1 and 5
- Claude Mythos 5.1 and 5
- Claude Opus 5.5, 5 and 4.8
- Claude Sonnet 5.5 and 5
- Claude Haiku 5.5

Four models from the Claude API list are absent: Claude Fable 5.2, Mythos 5.2, Opus 5.6 and Sonnet 5.6. The team could switch to a listed model such as Claude Opus 5.5. Amazon Bedrock (bedrock-runtime) is listed separately with its own set of models, which does include Claude Opus 5.6.